A solutions architect is asked by a teammate what happens to a company's text when an AI provider's safety system checks it. Does a person read it, and is a copy kept? For Claude's Enterprise Frontier Safeguards, one account comes from Meir Amiel, Salesforce's President and Chief Trust and Infrastructure Officer, in an interview Anthropic published on December 18, 2026.

Amiel said its automated review "is designed to be machine-only and ephemeral." He described the design in three parts. Customer content is analyzed in memory for the task. The review system does not retain that content. The output is intentionally limited to defined findings and operational signals, and it is not customer content. Amiel offered this as an example of security and privacy work done at the architecture level, not just the policy level. The architect should pass it on as Amiel's description of the design.